The runbook at a restaurant holding company says that a `400` from the add-on listing job means a certain organization-wide switch was turned off. This morning every request fails with `404` instead, even for brands that worked yesterday.

The runbook was written for a different kind of key. This job calls the Plugins API (Claude Enterprise only) with a key that has no organization of its own. Such a key must send the `organization_id` query parameter, naming the organization to read, on every request:

```
GET /v1/organizations/plugins?organization_id=<organization UUID>
```

While the Compliance API is off, it receives `404` on every request. The `400` applies to other keys that have `read:compliance_org_data` but neither `read:plugins` nor `read:org_audit`. For this job, the runbook should list a blanket `404` as a reason to check whether the Compliance API is on.